Two kinds of capture begin when a Claude Enterprise organization turns on the Compliance API: activity recording, and transcripts of local sessions (those that run on users' machines). Who performs the step depends on one question, whether the parent organization is enrolled in Centralized Management. If it is, a parent organization owner enables the API at `admin.claude.com/api-keys`. If not, the job falls to the primary owner on the claude.ai API settings page.